**Qt or GTK: Comparing the Two GUI Quickstarts for the Zoom Video SDK on Linux**

When an application built on the Zoom Video SDK for Linux needs a graphical interface, the Zoom plugin's `video-sdk/linux` skill names two starter templates. The Qt template lives at https://github.com/tanchunsiong/videosdk-linux-qt-quickstart and is the one that the skill marks as recommended. The GTK template lives at https://github.com/tanchunsiong/videosdk-linux-gtk-quickstart.

| | Qt quickstart | GTK quickstart |
|---|---|---|
| Toolkit | Qt6/Qt5, cross-platform | GTKmm 3.0, native Linux |
| Video rendering | QPainter and QImage | SDL2 and Cairo |
| Audio | ALSA playback | ALSA integration |
| Devices | Selection of camera, mic and speaker | Hot-swapping |
| Other listed features | YUV-to-RGB conversion (ITU-R BT.601), session management UI | Separate self and remote video panels, chat system |
| Local preview component | `QtPreviewVideoHandler` | `PreviewVideoHandler` |
| Remote video component | `QtRemoteVideoHandler` | `RemoteVideoRawDataHandler` |
| Rendering component | `QtVideoRenderer` | `VideoRenderer`, based on SDL2 |

Each template has components without a listed counterpart in the other. On the Qt side these are `QtMainWindow`, the main window with controls, and `QtVideoWidget`, which displays video. On the GTK side there is `VideoDisplayBridge`, the connection from the SDK to the renderer.

The GTK template's design is given as three layers. The GTK user interface is on top, a video processing layer is in the middle, and the Zoom Video SDK is at the bottom. Building it calls for the packages `libgtkmm-3.0-dev`, `libsdl2-dev`, `libasound2-dev`, `libcurl4-openssl-dev` and `cmake`, and the finished program is started as `./SkeletonDemo`.